Because a close § 101 eligibility question should not be decided by a non-specialist, a first-pass screen has to hand it off. The handoff takes the form of a yellow flag (🟡) and the words "§ 101 — route to specialist for Alice/Mayo analysis." Claude is told to apply that marking to anything borderline by the invention-intake skill, which Anthropic publishes in the ip-legal plugin of its claude-for-legal repository.